Switching a Claude API application from Claude Sonnet 5.6 to Claude Mythos 5.1 changes one setting even if the code never mentions it: the value in force goes from `medium` to `high`. The setting is the effort parameter, which steers how much the model thinks. Claude Fable 5.2 also defaults to `high`, whereas Claude Opus 5.6 and Claude Haiku 5.5 default to `medium`. Models without a listed default have no support for the parameter.